**Update Bundle Domain (Claude Tag, beta Organization API)**

Update Bundle Domain changes a Bundle Domain, the entry through which a Claude Tag Bundle allows or blocks requests. It belongs to Anthropic's beta Organization API and is called with `POST`:

```
POST /v1/organizations/claude_tag/bundles/{bundle_id}/domains/{domain_id}
```

The Bundle Domain keeps its identifier after the change. Any field that the request leaves out is unchanged, and this holds for fields inside `match` too. One case asks for more: a request that changes `action` must also send `ports`, `methods`, and `path_patterns`.